**Q: A broker sent me a spreadsheet where every number is typed in by hand. Could Claude turn that into something that recalculates, and would I be able to check its work?**

Yes on both counts, according to Anthropic's guide "The AI investment firm." Rebuilding a broker's hard-coded sheet as live formulas is one of three Excel requests the guide says analysts can make. The other two are rolling a coverage model forward from the 10-Q, a company's quarterly filing, and adding a sensitivity tab. Claude edits the workbook directly. For checking, it cites the cells behind each answer, so an analyst can trace a figure back to the place in the workbook that produced it.